`label` gives a metric a readable name in the claude-api skill's full eval report viewer. The metric panel above the Eval table should read cleanly without explanation, and a cryptic metric id there needs a `label`. Rendering problems of this kind are fixed in `_state.json` or in the runner's `grade` output, after which the report is rebuilt.